`user_profile.enforcement_action_opened`, an event type in the Claude API's organization webhooks beta whose delivery isn't live, doesn't cover earlier actions. You get no such event for an enforcement action (a restriction or ban) that opened before Anthropic turned on event delivery for your organization, or before you registered your endpoint. The action still shows on the profile. To find these, list your user profiles with both filters:

```
enforcement_status[]=restricted
enforcement_status[]=banned
```